Some products let the end customer steer the result toward any topic. A user might ask for a document, keep directing changes anywhere in it, and end up with text about whatever subject they chose; this is an open-ended drafting tool. Another user might type out any scene and receive a matching video; this is a video generator. Under Claude Platform's split of Claude-based offerings into promptable and non-promptable, the typical form of each is promptable.